Zoom OAuth errors 4717 and 4738 both concern something that has been disabled, and the OAuth error reference in the Zoom plugin for Claude sends developers to Zoom for each. Error 4717, "The app has been disabled", is resolved by contacting Zoom support to enable the app. Error 4738, "The token is disabled by admin.", means an admin turned off pre-approval for the related app for users under an account, and the guidance is to contact Zoom for further support.